For a touring theatre company, one lead agent plans the whole season and hands each city's venue search to a separate helper. The tour has 40 stops. The developer's capacity check counts only helpers that are busy right now, so it always reports plenty of room.

That count is wrong for Claude Managed Agents (beta). A multiagent session allows at most 25 child threads, one thread being a subagent's own event stream and history, and an idle thread holds its slot until it is archived. To release a finished city's slot, send `POST /v1/sessions/{sid}/threads/{tid}/archive`, or use the Python SDK:

```python
client.beta.sessions.threads.archive(thread_id, session_id=session_id)
```

The capacity check should count unarchived child threads, idle ones included. It should skip two exempt kinds: advisor threads, where the agent consults an advisor mid-turn, and threads that belong to a dynamic workflow run.